Before recommending an automated reviewer to a client, a freelance security consultant wants to try it on her own laptop against one particular pull request, without setting up a workflow on GitHub first.

The tool she is considering is the Claude Code Security Reviewer, kept in the repository anthropics/claude-code-security-review. It normally runs as a GitHub Action that uses Claude to look for vulnerabilities in code changes. It can also be run locally against a specific pull request, and for that the README, under its "Local Development" heading, sends readers to the evaluation framework documentation at `claudecode/evals/README.md`.

That file sits in the `evals/` directory inside `claudecode/`, which the README's architecture overview describes as "Eval tooling to test CC on arbitrary PRs". The consultant should open `claudecode/evals/README.md` for the steps, since the top-level README only points there.